The metrics skills in the LaunchDarkly plugin for Claude help with measurement for experiments and rollouts. They cover three tasks: choosing the right metric for the experiment or rollout, creating that metric, and adding the `track()` call to the user's code. The plugin's marketplace listing describes these skills under CodeControl, next to its feature flag capabilities.